Priya is building a research assistant for a small consulting firm, and her to-do list includes writing a search integration, a place to run Python and a way to keep notes between sessions. Before she writes any of it as custom tools, she should look at the built-in tools on Claude Platform. These are capabilities common enough that Anthropic ships them pre-built.

Built-in tools come in two categories, and the difference is where they run. Server tools, such as web search, code execution and web fetch, run on Anthropic's infrastructure. Client tools, such as memory and bash, run wherever the developer's own code runs. For Priya, search and Python execution fall into the first group, and cross-session notes fall into the second. Custom tools remain available for anything specific to her firm.